**Why `deniedMcpServers` doesn't remove Claude Desktop's tools**

An administrator who wants Code tab sessions to run without the extra tools that the Claude Desktop app contributes may first try listing them in `deniedMcpServers` or leaving them out of `allowedMcpServers`. Neither key works for this purpose. The Code tab is Claude Code inside Claude Desktop, and the working method is to target the MCP servers behind those tools with permission rules. Put an entry for each server in the `deny` list under `permissions`, in whichever managed settings reach the session.